Moving a Rust application from Amazon Bedrock's `bedrock-runtime` endpoint to `bedrock-mantle` needs no new Cargo feature in the beta Anthropic Rust SDK. The feature stays `bedrock`, and the module imported from `anthropic::platforms` changes from `bedrock` to `bedrock_mantle`. Moving to Claude Platform on AWS is different, since both names change: that platform uses the `aws` feature with the `aws` module.

```rust
use anthropic::platforms::bedrock;        // bedrock-runtime
use anthropic::platforms::bedrock_mantle; // bedrock-mantle
use anthropic::platforms::aws;            // Claude Platform on AWS
```